**Linked billing: identify the billed organization, then its funds**

Linked billing, a beta Claude Platform OAuth feature, pays for an app's Claude API request from whichever organization is billed. That's the customer's organization when your app bills a customer, and your organization when another company's app bills you. Credit bought in the Claude Console for that organization is usable, and an organization on invoiced billing receives an invoice for the requests. Some promotional credits from Anthropic can't be spent this way.